**The simplest way to cache a growing interview**

A developer building a mock job-interview coach wants caching for sessions that run to dozens of turns. Her plan involves a helper function that finds the newest message, tags it for caching, and removes the tag from the previous one. She suspects there is an easier route.

Automatic caching on Claude Platform is that route. It is prompt caching controlled by one top-level `cache_control` field on the request, rather than by markers on individual content blocks. The cache breakpoint, the point that marks the end of the cached prefix, goes on the last cacheable block. As the conversation grows, the breakpoint moves forward. The coach includes the top-level `cache_control` field in its requests, appends each new turn as usual, and needs no helper to relocate anything.